Most visitors to an appliance maker's manual-lookup page ask two questions about the same manual and leave. The developer wants to know whether storing the manual for reuse saves money at such low repetition.

For Claude prompt caching, the answer depends on the TTL (the entry's lifetime) and the model's read price. On models where cache reads cost about 0.1× base input price:

- The 5-minute TTL breaks even at two requests: 1.25× for the write plus 0.1× for the read is 1.35×, against 2× uncached.
- The 1-hour TTL needs at least three requests: 2× plus 0.2× is 2.2×, against 3× uncached.

Two quick questions therefore favor the default `{"type": "ephemeral"}`. Models with cheaper reads, such as 0.05× on Claude Sonnet 5.6 or 0.025× on Claude Fable 5.2, move these break-evens proportionally.